`sandbox.autoAllowBashIfSandboxed` selects auto-allow, the Claude Code sandbox mode that approves most sandboxed Bash commands for you. To use it from `~/.claude/settings.json`, set it to `true` together with `sandbox.enabled`:

```json
{
  "sandbox": {
    "enabled": true,
    "autoAllowBashIfSandboxed": true
  }
}
```

The mode carries a risk. Bash commands can modify or remove files without a prompt in any folder that sandboxed commands may write to, and a script written there can later run outside the sandbox. In Claude Code v2.1.345 and later, auto-allow doesn't approve commands while the auto permission mode is in use.